**Worked example: counting verifier votes in the math-olympiad skill**

The math-olympiad skill, published in Anthropic's claude-plugins-official repository, checks an olympiad proof with several adversarial verifier agents. Its vote is asymmetric: 4 verifiers are needed to confirm a proof and 2 to refute it. A rule called the pigeonhole exit stops the launching of verifiers once the outcome is decided. Three illustrative cases, each allowing up to five verifiers, show the arithmetic.

| Verdicts so far | Result | Verifiers launched |
| --- | --- | --- |
| confirm, confirm, confirm, confirm | Confirmed | 4 |
| refute, refute | Refuted | 2 |
| confirm, refute, confirm, confirm, confirm | Confirmed | 5 |

The first two rows end early because further votes cannot change the result. By the skill's own figure, the exit saves about 30% of verification cost on clear cases. In the third row one flaky verifier dissents and the proof survives, although a second dissent would have refuted it.

No verifier in these rows knows how the others voted. Under dual context isolation, each one is blind to the other verdicts, because social proof biases judgment, and blind to the solver's thinking trace, because that trace biases toward agreement. Each believes it is the first to check.

When revision cannot close a hole, Claude abstains and keeps the partial results, using this format:

```
**Verdict**: no confident solution

**What was tried**: [approaches]
**What WAS proven**: [any lemma or partial result that survived verification]
**Where it breaks**: [the unfixed hole]
```

The skill accepts solving fewer problems in this way because its target is conditional accuracy, meaning being right when it says "solved", and not coverage.